**Can Claude actually change my files through the API, or does it only tell me what to change?**

Claude can work on files directly if you give it the text editor tool. This is an Anthropic-defined tool for the Claude API, meaning Anthropic supplies its schema, and it lets Claude view, create and modify text files. With it, Claude goes beyond proposing a fix in chat and requests the actual edit, which your application then applies. That makes it useful for debugging, fixing and improving source code, and the same applies to other text documents. You enable it in a Messages API request under the name `str_replace_based_edit_tool`, using a versioned type such as `text_editor_20250728`.